"How often do our members run this skill?" and "Is anyone using that plugin Anthropic published?" are both usage questions. A Claude Enterprise organization will not get either answer by listing plugins through the Plugins API, since that API leaves usage reporting to another interface and does not inventory Anthropic's own plugins at all. Both questions belong to the Analytics APIs, which report the plugins and skills members use and the frequency of that use.